# Worked example: saving and resuming an agent session in Redis (Claude Agent SDK for Python)

A developer wants an agent's transcript kept in Redis so that a later call can continue the same conversation. The Claude Agent SDK for Python supports this through `SessionStore`, the protocol for transcript storage backends, and offers a reference adapter named `RedisSessionStore`. The adapter is example code that is not packaged with the SDK and not maintained as production code, so she copies `redis_session_store.py` into her project.

It runs on the `redis.asyncio` client from `redis-py`, which she installs next to the SDK:

```bash
pip install claude-agent-sdk redis
```

Her first script builds the store and hands it to `query()`:

```python
import anyio
import redis.asyncio as redis
from claude_agent_sdk import ClaudeAgentOptions, ResultMessage, query

from redis_session_store import RedisSessionStore

store = RedisSessionStore(
    client=redis.Redis(host="localhost", port=6379, decode_responses=True),
    prefix="transcripts",
)


async def main() -> None:
    async for message in query(
        prompt="Hello!",
        options=ClaudeAgentOptions(session_store=store),
    ):
        if isinstance(message, ResultMessage) and message.subtype == "success":
            print(message.result)


anyio.run(main)
```

She cannot drop `decode_responses=True`. The adapter parses each stored list element with `json.loads` and expects `str` values, not `bytes`.

While the conversation runs, every `append()` call sends an `RPUSH` together with an index update inside one `MULTI`. To read the transcript back, `load()` issues `LRANGE 0 -1`, which returns the whole list.

To continue, she passes the same store along with the earlier session's ID in `resume`:

```python
async for message in query(
    prompt="Continue where we left off",
    options=ClaudeAgentOptions(
        session_store=store,
        resume="previous-session-id",
    ),
):
    ...
```